An IT coordinator at a logistics company keeps an inventory of what each add-on brings into Claude. A colleague wants to install a weather one, so she needs the exact names of the tools it exposes.

The Claude marketplace listing for the Tomorrow.io Weather MCP App names nine tools:

```
tio_mcp_apps_list_widgets
tio_mcp_apps_show_aqi_6
tio_mcp_apps_show_aqi_mini
tio_mcp_apps_show_aqi_pollen
tio_mcp_apps_show_aqi_pollutant
tio_mcp_apps_show_current_6
tio_mcp_apps_show_fire
tio_mcp_apps_show_summary
tio_mcp_apps_show_upcoming
```

All nine share the prefix `tio_mcp_apps_`. One name continues with `list_widgets`, and the other eight continue with `show_`; four of those eight begin `show_aqi_`. The app provides interactive weather, air quality, pollen and wildfire-risk widgets. According to the listing, her colleague just asks a question in natural language and Claude renders the right widget automatically.